SSH sessions in Claude Desktop were changed in v19.56994.1 (2026-12-22) to load the same plugin skills as sessions on the user's own computer. One consequence affected plugins whose marketplace entry lists only some of the skills in the plugin's repository: the unlisted skills may no longer load on SSH hosts. Installing a plugin that lists the missing skill brings it back.